**Q: How do I unsubscribe from an MCP notification stream?**

The method depends on the transport. For a subscription opened with `subscriptions/listen` in the Model Context Protocol (MCP) specification version 2026-07-28, an HTTP client cancels by closing the SSE (server-sent events) stream. A stdio client, whose subscriptions all share one channel, cancels by sending `notifications/cancelled` that references the request ID of the `subscriptions/listen` request. If the subscription was opened by a request with `"id": 1`, the cancellation on stdio refers to request ID `1`.